# Web search and web fetch on a self-hosted Claude Managed Agents server

Claude Managed Agents has two web tools. The `web_search` tool lets an agent search the web, and the `web_fetch` tool lets it read pages. On a self-hosted server, both tools work through the inference provider, and both are off by default. An operator has to turn them on before any agent can use them.

Self-hosting is available on request. An organization that wants self-hosted Claude Managed Agents contacts its Anthropic account team to ask for access.

Two situations call for the web tools. In the first, agents need to research a topic or read current documentation. In the second, agents are moving from the hosted service to a self-hosted server and should keep the web access that they already had. Because the self-hosted default is off, moved agents keep that access only when the tools are enabled on the server.

The execution path has a consequence for network design. The inference provider runs every search and every fetch, so the work happens outside the sandboxes that you operate. A sandbox's network rules therefore have no effect on `web_search` or `web_fetch`. Blocking a site at the sandbox level does not stop an agent from reading that site with `web_fetch`.

After the tools are on, each agent's own web search and web fetch restrictions determine what that agent can read. This part behaves the same way on a self-hosted server as it does on the hosted service.